An incomplete Claude API message request never gets as far as running in Rust: the compiler rejects code that leaves out a required parameter. This check comes from how the beta Anthropic Rust SDK assembles requests, with one chained method per parameter and a final `.build()`:

```rust
let question = MessageParam::user("Hello, Claude");
let params = MessageCreateParams::builder()
    .model(Model::ClaudeOpus5_6)
    .max_tokens(1024)
    .messages([question])
    .build();
```

The chain starts at `MessageCreateParams::builder()`.